**`paymentToInternalAccounts` is described as COA-mapped payment accounts, so that's where I get `depositAccountId` for `matchApAr`, correct?**

No. The `tres-invoice-bill-matching` skill in the TRES Finance plugin does list the `paymentToInternalAccounts` query as the operation for COA-mapped payment accounts, but it warns that this query maps wallet to asset on the TRES side, is useful for payout workflows, and is not the source of `depositAccountId` for the `matchApAr` mutation. That value is an ERP integration account: the GL account in Xero, QuickBooks Online or NetSuite that the bill posts against. The skill first reads `depositAccount.id` on the `erpBills` or `erpInvoices` result. If it is null, the skill queries `integrationAccount(integration: <erpId>, first: 100)` and has the user choose among the ASSET-type accounts.